**Q: MYOB report, "last quarter": calendar or financial?**

Financial, unless the owner says calendar. For MYOB reports, the report-builder skill in Anthropic's Small Business plugin reads any period reference, such as "last quarter" or "FYTD" (financial year to date), as referring to the business financial year. An owner who wants calendar quarters has to say so. The skill also tells Claude to resolve the financial-year dates once and then reuse those dates across the whole run, rather than working them out again for each metric.